An LLM-generated classroom artifact can be checked in three ways with the same set of criteria: by a language model acting as judge, by human evaluators, or by deterministic scoring once the criteria are adapted for it. The first route, the LLM-as-judge prompt, is the one the criteria were designed for. Each of them targets a specific aspect of the artifact, and together they make up the rubrics in the `evals` directory of anthropics/k12-teacher-skills.